Claude Duet is an app from Anthropic made for busy professionals. In it, Claude works as a proactive agent, meaning that Claude comes to the user first. Anthropic describes the app as one where Claude knows what needs the user and keeps work moving without constant prompting. The company presented it with the tagline "Your Proactive Agent for Work."